**Agent view compared with Projects**

Agent view in Claude Code (research preview, opened with `claude agents`) runs its sessions on your own machine, and you are the one who dispatches each of them. It isn't the feature for cloud work that Claude coordinates. If you want Claude to start and track parallel sessions in the cloud from one conversation, use Projects instead.